**Briefing: deleting chats, files, projects and documents through the Compliance API**

Anthropic's Compliance API lets a caller delete several kinds of content under `/v1/compliance/apps`. This briefing covers four of the delete operations and the read calls that sit beside them.

**A whole chat.** `DELETE /v1/compliance/apps/chats/{claude_chat_id}` removes more than the chat record. It permanently deletes the chat and all of its associated messages and files. Anthropic describes this as a destructive operation that cannot be undone.

**A single chat file.** `DELETE /v1/compliance/apps/chats/files/{claude_file_id}` permanently deletes one specific file, and it is equally irreversible. `GET` on that same path returns the metadata of a file referenced in chat messages without downloading it, while `GET /v1/compliance/apps/chats/files/{claude_file_id}/content` downloads the bytes.

**A project.** `DELETE /v1/compliance/apps/projects/{project_id}` deletes a project for compliance purposes. `GET` on that path returns detailed information for the project. `GET /v1/compliance/apps/projects` lists project metadata with filtering, ordered by `created_at` from earliest to latest.

**A project document.** `DELETE /v1/compliance/apps/projects/documents/{document_id}` deletes a project document for compliance purposes. The document's content and detailed information come from `GET` on the same path, and `GET /v1/compliance/apps/projects/documents/{document_id}/metadata` returns only the metadata, without the content body.

**Difference in reach.** The two chat-related deletions differ in how much they remove. Deleting by `claude_file_id` targets one file, whereas deleting by `claude_chat_id` takes the chat's messages and files with it. Neither can be reversed once performed.